An organization using Claude Tag may decide that its members should not message Claude directly in Slack at all. That choice is available at the level of the entire organization, and the person who can make it holds the Owner role. The Owner does so by turning off direct messages (DMs) with `@Claude`, the option to allow or disable direct messages.